An organization's retention setting can explain why calls to Claude Opus 5.5 and Claude Sonnet 5.6 succeed while calls to a sibling model fail with a 400. Neither of those two models requires data retention, but Claude Opus 5.6 does, unless Anthropic has authorized the organization to run it with zero data retention (ZDR). The rejection says: "In order to access this model, your organization or workspace must have data retention enabled." Developers reaching Claude Opus 5.6 through a cloud platform may have to switch on 30-day retention there.